**Q: I assumed a Claude Code scheduled task keeps one checkout around and picks up where it left off. Which code does a run really start from?**

It gets a new clone. A Claude Code cloud scheduled task (formerly a routine, in research preview) clones each repository you added on every run, and Claude starts from the repository's default branch unless your prompt specifies otherwise.

One exception applies to GitHub triggers. If a pull request event triggers the run, and that pull request's repository is the first repository in the task, that repository starts from the pull request's head commit instead of the default branch. For a PR review task with several repositories, the order therefore matters: put the repository whose pull requests you review first.